"What do I put for `client_id`?" asks a volunteer who maintains a running club's race leaderboard. She is starting on a login that uses members' Claude accounts and has a blank constant at the top of her Python file.

That value comes from registration, which happens before any sign-in code is written. For Sign in with Claude, currently in beta on Claude Platform, you first set up your sign-in app. Registering this OAuth app gives it a client ID, the identifier that the app sends in its authorization request. You copy it from platform.claude.com, and it has this form:

```python
# Copy from platform.claude.com after you register your OAuth app.
CLIENT_ID = "clid_01ABcDeFgHiJkLmNoPqRsTuV"
```

The string above only illustrates the format, so she replaces it with her own app's ID. It then goes into the `client_id` parameter of the URL that sends members to `https://auth.claude.com/oauth/authorize`.